Setting a 5,000-token thinking budget on Claude Opus 4.5 doesn't guarantee 5,000 tokens of thinking. Use may fall short of that figure or run over it, since the Claude API doesn't enforce the budget when it runs out. A developer who needs a firm ceiling gets it from `max_tokens`. That field can't be 0 here, because `max_tokens: 0` brings a 400 error and cache pre-warming is therefore ruled out. All of this describes `budget_tokens` in extended thinking, a deprecated setting.